Session history and the sessions list in the Claude Code VS Code extension show the sessions (saved conversations with Claude) for the folder you currently have open. A conversation begun in another folder becomes visible when you open the folder where you started it. Sessions that you started on claude.ai are found in the **Cloud** tab, which was the **Web** tab before v2.1.333.